**How to define a tool and return its result with the Anthropic Python SDK**

These steps connect one tool to Claude through `client.messages.create` in the Claude API. They assume a `messages` list that holds the conversation and a `response` returned by the latest call.

**1. Describe the tool.** The `tools` array tells Claude what it can use. Every entry needs a `name`, a `description`, and an `input_schema`, which is a JSON schema for the inputs.

```python
tools = [
    {
        "name": "get_weather",
        "description": "Get the current weather for a city.",
        "input_schema": {
            "type": "object",
            "properties": {
                "city": {
                    "type": "string",
                    "description": "The city to get weather for",
                }
            },
            "required": ["city"],
        },
    }
]
```

**2. Run what Claude requests.** When `response.stop_reason` is `tool_use`, walk through `response.content` and pick out the `tool_use` blocks. Pass each block's `name` and `input` to your own function, here `run_tool`, and wrap the output in a `tool_result` whose `tool_use_id` is the block's `id`.

```python
tool_results = []
for block in response.content:
    if block.type == "tool_use":
        result = run_tool(block.name, block.input)
        tool_results.append(
            {"type": "tool_result", "tool_use_id": block.id, "content": result}
        )
```

**3. Extend the conversation by two messages.** Claude's reply goes in first under the `assistant` role. All of the tool results follow together in one `user` message. Then call the API again so that Claude can answer.

```python
messages.append({"role": "assistant", "content": response.content})
messages.append({"role": "user", "content": tool_results})
```

**4. Read the final answer.** Once the stop reason is `end_turn`, print the text blocks and break out of the loop.

```python
for block in response.content:
    if block.type == "text":
        print(block.text)
```

Break on any other stop reason as well, such as `max_tokens` or `refusal`, so that the same request is not sent and billed again.